**`claude.googleapis.com` URL layout and token for Archive Session Thread**

`claude.googleapis.com` is the host in the Google Cloud (Anthropic managed) example of Archive Session Thread, the Managed Agents beta endpoint that archives a session's thread. The project and the workspace ID are part of the path:

```
/v1/projects/{project}/locations/global/workspaces/{workspace_id}/invoke/v1/sessions/{session_id}/threads/{thread_id}/archive
```

Authentication uses a bearer token, which the example obtains by running `gcloud auth application-default print-access-token` inside the `Authorization` header. The location segment is `global`.